Two network engineers at a logistics firm disagree about encryption. Omar's site has a load balancer that already ends TLS connections. Lena's site has a single host with a certificate of its own. Both are deploying Claude Code's self-hosted Agent Proxy and wonder whose setup is correct.

Each is valid, provided that a proxy uses only one of the two ways. Lena puts TLS at the listener by setting both the listener certificate and its private key:

```bash
export SELF_HOSTED_AGENT_PROXY_TLS_CERT_FILE=/etc/agent-proxy/listener.crt
export SELF_HOSTED_AGENT_PROXY_TLS_KEY_FILE=/etc/agent-proxy/listener.key
```

Omar's proxy sits behind a TLS terminator, meaning a load balancer or another proxy in front that terminates TLS. He changes one variable from its default of `false` and leaves the two certificate variables unset:

```bash
export SELF_HOSTED_AGENT_PROXY_TLS_TERMINATED_IN_FRONT=true
```

The Agent Proxy reads these environment variables when it starts.